**Our system prompt goes out to the Claude API every minute or so. I assumed the 1-hour cache is the "better" tier, so should I upgrade to it?**

No, stay on the default 5-minute cache. In Claude prompt caching, a prompt that you send at a regular cadence, more often than every 5 minutes, keeps its 5-minute entry refreshing at no additional charge. Your once-a-minute traffic already keeps the entry alive. The 1-hour duration comes at additional cost, and it is meant for prompts with longer gaps between uses.

Keep the plain form of `cache_control` on your system prompt block, with no `ttl` field:

```json
"cache_control": {
  "type": "ephemeral"
}
```